Two separate GitHub credentials go into a Claude Managed Agents (beta) session that edits a repo and opens pull requests. One is the clone token for the repository, and the other is the OAuth credential for the GitHub MCP server that the agent declares. They are not interchangeable: the clone token belongs in `authorization_token` on the `github_repository` resource, and the OAuth credential lives in a vault attached through `vault_ids` in `sessions.create()`. In Python:

```python
import os

session = client.beta.sessions.create(
    agent=agent.id,
    environment_id=env_id,
    vault_ids=[vault_id],
    resources=[{
        "type": "github_repository",
        "url": "https://github.com/owner/repo",
        "authorization_token": os.environ["GITHUB_TOKEN"],
        "checkout": {"type": "branch", "name": "main"},
    }],
)
```